**Producing an offer letter draft with Claude**

An offer letter draft that contains terms, an equity breakdown and a benefits summary can be generated from four inputs: the role, the level, the location and the comp (compensation) details. The letter covers compensation, the start date and the terms of the offer. In Anthropic's HR Plugin (`human-resources`), the slash command that runs this workflow is `/draft-offer`, which the user types to begin:

```
/draft-offer
```